**One unknown hook event no longer discards all Claude Code settings**

Losing a whole settings file over a single unrecognized hook event name was the behavior that Claude Code 2.1.101 ended on April 10, 2026. From that release, the presence of such a name did not cause Claude Code to ignore everything in the file. This settings resilience improvement applied to `settings.json`.